**Vulnerabilities that existing scanners missed at Comcast and Booz Allen**

Security teams at Comcast and Booz Allen found, validated and fixed vulnerabilities that their existing scanners had missed, Anthropic reported on October 6, 2026. Some flaws sit in a single file, and others show up only when components interact. Anthropic says catching both kinds is helped by models that piece together code, configuration and the behavior of a live application. The two companies did this work with Claude Mythos-class models, accessed through the Project Glasswing program.